**Guarding a FileChanged hook that rewrites its file**

A Claude Code `FileChanged` hook that rewrites the file it watches needs a guard testing for exactly what it fixes. Claude Code runs the hook again after every rewrite, and `perl -i` rewrites the file even when it substitutes nothing, so a looser guard loops forever. In this line-ending normalizer, `grep` looks for the same thing `perl` removes, a CR at the end of a line, so the run after a normalization leaves the file untouched:

```bash
#!/bin/bash
FILE=$(jq -r .file_path)
if grep -q $'\r$' "$FILE"; then
  perl -pi -e 's/\r$//' "$FILE"
fi
```